**A declined reply saved as a finished article**

An encyclopedia-style site about poisonous plants generates draft entries with Claude. Its pipeline has a simple rule: if the call throws an exception, retry; otherwise store the result as a draft. An editor finds a few stored drafts that contain no article, though the logs show no failures.

One cause to check is a classifier refusal. On Claude Platform, some models have safety classifiers that can decline a request, and the decline comes back as a normal response, not as an error. No exception fires, so the pipeline's retry branch never runs and the response goes down the success path.

The fix is to inspect each response for a refusal before storing it. To have refused requests retried on another model, Claude Platform offers client-side fallback (Anthropic SDK middleware) and server-side fallback (the API retries within the same call).